Running a Claude Managed Agents server yourself starts with getting access, and there are two situations to tell apart. If none of your Claude Console organizations has access yet, the contact for a request is your Anthropic account team. If a Console organization that you are a member of has it already, what remains is to sign in at platform.claude.com and make that organization the active one. Both paths lead to the offering called self-hosted Claude Managed Agents.